**How do I stop Claude Code's sandboxed commands from reading my Postgres password file and my GitHub token? I sometimes turn filesystem isolation off, if that matters.**

Add two `deny` entries under `sandbox.credentials`:

```json
{
  "sandbox": {
    "credentials": {
      "files": [{ "path": "~/.pgpass", "mode": "deny" }],
      "envVars": [{ "name": "GITHUB_TOKEN", "mode": "deny" }]
    }
  }
}
```

The first hides the contents of `~/.pgpass`. The second removes `GITHUB_TOKEN` from the environment that sandboxed commands start with.

Disabling filesystem isolation does matter. The `deny` protection for files is part of the filesystem layer, so with `sandbox.filesystem.disabled` in effect, the `~/.pgpass` entry no longer applies. Entries in `envVars` keep working, so the token variable is still removed.